**Comparing two questions by how much thinking they used**

Which of two user questions made a Claude API agent spend more on reasoning? The printed reasoning can't settle it, because that text is a summary and carries no information about cost. The comparison needs two running sums per question: output tokens and thinking tokens, collected from the `usage` of each request sent until the final answer. A question that takes two tool calls and a reply contributes three sets of numbers. Those per-turn totals answer what the summarized thinking text cannot.